Three weeks into drafting a funding proposal, a grant-writing assistant has a history full of abandoned outlines. Its developer wants to overwrite the first sixty turns with one paragraph while keeping the server-side conversation going.

Message threads, a Claude API beta (header `message-threads-2026-08-12`) that stores a conversation so later requests send only new messages, don't allow that edit. A thread is append-only, so its earlier turns can't be replaced with a summary. Compacting means starting a new thread from the summary, using `"thread": {"type": "create"}`.

The summary has two possible authors. The app's code can write it and send it as an ordinary message alongside `system` and `tools`. Alternatively, the API can write it when the conversation reaches a token threshold, which threads support on the Claude API, Claude Platform on AWS, and Claude in Microsoft Foundry.